**`client_tool_results.only.tools`**

`only.tools` under `client_tool_results` lists the tools whose results contribute URLs that the `web_fetch` tool may fetch. It is a read-only list in the `anthropic_beta_agents` data source of the Anthropic Terraform provider, at:

```
items.tools.agent_toolset_20260401.configs.web_fetch.url_sources.client_tool_results.only.tools
```

It holds between 1 and 128 entries, and each must have a different name. An empty list is rejected, and "none" is used to allow no tool's results.